After enabling prompt caching in a screenplay feedback app, a developer sees `input_tokens` fall to a few dozen per request, although a full script goes out every time. He suspects the script is being dropped.

The small number is expected. With prompt caching on the Claude API, `input_tokens` covers only what comes after the last cache breakpoint, the marker ending the cached portion of the prompt. Those tokens were neither read from the cache nor used to create a cache entry. In his app that is the writer's short question placed after the cache-marked script.

The script's tokens appear elsewhere in `usage`: under `cache_read_input_tokens` when reused, or `cache_creation_input_tokens` when first stored. When caching is effective, `input_tokens` is typically far below the total input. He should keep that in mind when reasoning about costs and rate limits, and add all three fields to get the full input size.